MCP Core Maintainers cite the Model Context Protocol (MCP) design principles when they accept or reject Specification Enhancement Proposals (SEPs). The principles therefore matter directly to anyone writing a SEP. If a proposal cuts against one of them, for example by adding a second way to solve a problem despite "convergence over choice," it should state that conflict and argue why it is justified.